**`tracer_provider` option in the Anthropic SDK**

`tracer_provider` chooses which tracer provider gets the Anthropic SDK's OpenTelemetry spans. A tracer provider is the object that creates spans and passes them to an exporter. When the option is not set, the SDK defaults to the provider that your application registered. The equivalents are `tracerProvider` in TypeScript, Java and PHP, `AddSource("com.anthropic.sdk.csharp*")` in C#, `option.WithTracerProvider()` in Go and `OpenTelemetry::tracer_provider()` in Rust.